Customers using Claude on Vertex AI or Amazon Bedrock were the ones reached by a pricing announcement dated September 29, 2025. Prices on the Claude API itself stayed as they were, since the change did not extend there. What Anthropic introduced for those two platforms that day was called global endpoint pricing.